**Which `anthropic-beta` value do raw HTTP calls need for workload authorization grants? Is there a dedicated WAG header?**

The required header value is the Managed Agents one, `managed-agents-2026-04-01`. Workload authorization grants are offered through Managed Agents on the Claude API and are in beta on every model. Your organization also has to request access. This cURL request creates a `wag` credential with the header in place:

```bash
curl --fail-with-body -sS \
  https://api.anthropic.com/v1/vaults/vlt_011CZkZDLs7fYzm1hXNPeRjv/credentials \
  -H "Authorization: Bearer $(ant auth print-credentials --access-token)" \
  -H "anthropic-version: 2026-10-21" \
  -H "anthropic-beta: managed-agents-2026-04-01" \
  -H "content-type: application/json" \
  -d '{
    "display_name": "Tickets",
    "auth": {
      "type": "wag",
      "mcp_server_url": "https://mcp.example.com/mcp",
      "scope": "tickets:read"
    }
  }'
```

Replace the vault ID, server URL, and scope with your own values.